An IT technician at a veterinary clinic has registered the Zoom app and added its permissions, and now needs the link that the practice manager opens to grant access. The OAuth guide in the partner-built Zoom plugin, from Anthropic's knowledge-work-plugins repository, gives the authorization URL for Zoom MCP:

```
https://zoom.us/oauth/authorize?response_type=code&client_id=YOUR_CLIENT_ID&redirect_uri=YOUR_REDIRECT_URI
```

The technician replaces `YOUR_CLIENT_ID` with the app's client ID and `YOUR_REDIRECT_URI` with the redirect URL set on the app. The person who signs in must be the Zoom user who should authorize the app, in this case the practice manager, because the setup uses user-level OAuth and each user authorizes with their own account. After that user approves the requested scopes, the `code` value is copied from the redirect URL. That code is what gets exchanged for tokens in the next step.